Four to five percentage points of apparent saving disappeared when a frontier-hard Claude cost program stopped looking at its luckiest run. Versus the same model at high effort, the reduction went from 50% to 46%; versus the older model used as baseline, it went from 48% to 43%. The larger numbers came from the one cheapest pass seen during selection, and the smaller ones from averaging new runs of the winning configuration. A cost search should publish the smaller pair, known as the fresh-run means.